**Questions from a team that routes easy turns to a cheaper Claude model**

*Our Claude API traffic shows `model_binding_mismatch`. Where does it come from?*
Preserved thinking ties each thinking block to the model that produced it, and this result means the receiving model cannot read the block. Search your code for model IDs selected turn by turn, and for router or fallback logic. These are the usual ways that one conversation ends up on several models.

*Should we prepare a separate history for the cheaper model?*
No. Every model should receive the same `messages`. The one exception is a model that rejects `role: "system"` messages, for which you omit those messages.

*How do we get the reasoning back?*
That is a routing decision with two options. You can pin the conversation to the model that produced the thinking, or you can keep routing and accept that turns on the older model run without the newer model's reasoning.

*Each of our models has its own fixed `system` prompt and tool set. Neither ever changes. Is that safe?*
It is unsafe wherever one model prefix-checks another's blocks, meaning that it verifies the conversation before the block is unchanged. Per-model prompts or tools count as a break in that case, even though each one is constant. Send identical `system` and `tools` values to the models involved.

*Can our CI catch this by diffing each request against the one before it?*
A diff alone cannot be trusted once prompts vary per model. It can raise an alarm on a pair of requests that the API accepts, and it can stay quiet on a pair that the API rejects. Treat its output as a lead, and probe the API with the real requests to confirm the outcome.